Zingage's handling of an overnight call-out appears as a real example in Anthropic's case study on the Claude-powered home care platform. At 1:45 AM, a caregiver at a private pay agency called to say she couldn't make her morning shift. Zingage's voice agent recognized her, confirmed the affected shift, and passed the details to the coordination system, which queried the electronic medical record (EMR), texted 23 caregivers, and made AI-powered phone calls to qualified replacements. By 3:36 AM, a replacement was confirmed and assigned in the EMR, and shift notes were posted.